The `environment` key in `docker-compose.yaml` holds the forward proxy address for a Claude Enterprise MCP tunnel on Docker Compose. For the `tunnel-client` service, use the `environment` key that is already there. For the `setup` service, add one. In both, the line takes this form:

```yaml
environment:
  HTTPS_PROXY: http://proxy.example.corp:3128
```

Skip `setup` if you deleted that service in order to use your own server certificate.